Three jobs come before acting on a Claude Managed Agents webhook: confirming the signature, refusing payloads older than roughly 5 minutes, and parsing the body into an event. None of them needs custom code, and writing your own verification is discouraged. One beta SDK call does all three when given the raw body and the unmodified headers: `client.beta.webhooks.unwrap()`. A Python Flask handler calls it this way:

```python
import anthropic
from flask import request

client = anthropic.Anthropic()

# inside the route handler
event = client.beta.webhooks.unwrap(
    request.get_data(as_text=True),
    headers=dict(request.headers),
)
```